**Q: Claude Code config is just one global file per machine, right? Our monorepo has very different needs in different folders.**

No, a single global file isn't your only option. Claude Code supports configuration at four scopes: for a whole codebase, for a subfolder, for an individual user, and across an organization through enterprise-wide policies. For your monorepo, the subfolder scope is the relevant one, because it lets one part of the repository be configured differently from another. Personal preferences fit the per-user scope, while rules that should reach everybody in a company belong in enterprise-wide policies. Whatever your team should have in common is best kept in a `settings.json` that is checked into git.